# Decision Guide: The Signature Gate in /vendor-ai-review

The `/vendor-ai-review` skill, part of the ai-governance-legal plugin in anthropics/claude-for-legal, places a confirmation gate in front of any recommendation to sign a vendor AI agreement. These questions determine what it tells Claude to do.

**Is this a draft or the execution version?** Review and redline drafts prepared for attorney consideration do not require the gate. It applies before recommending signature of the version that the company will execute.

**Who is the user?** Claude reads `## Who's using this` in `~/.claude/plugins/config/claude-for-legal/ai-governance-legal/CLAUDE.md`. If the Role is Non-lawyer, it notes that signing has legal consequences and asks whether the user has reviewed the agreement with an attorney.

**Was the answer yes?** Only an explicit yes lets Claude move past the gate.

**Was the answer no?** Claude produces a 1-page brief to take to an attorney. It covers the vendor and use case, the key terms reviewed (data use, liability, auditability, model change, human review), where vendor positions diverge from policy, what is being accepted, what could go wrong, and what to ask.

**Does the user need to find counsel?** The skill names the professional regulator's referral service as the fastest starting point. That means the state bar in the US, the SRA or Bar Standards Board in England & Wales, the Law Society in Scotland, Northern Ireland, Ireland, Canada or Australia, or the local equivalent.

**Where can the review be sent?** The report itself warns that it derives from vendor terms typically confidential under NDA and may be privileged. Forwarding it to the vendor or posting it in an open channel can waive privilege and breach the NDA.